Once a support team has defined its categories, whether by the kind of problem, how urgent it is or the expertise it calls for, Claude can read each ticket and assign it to one of them. That is a classification task, and it needs a classification prompt. Claude can also produce the first version of this prompt, using a Claude Cookbook notebook found at `misc/metaprompt.ipynb` and known as the metaprompt recipe.